# Reading a trace: three requests for one question

A travel app on the Claude API offers two user-defined tools, `find_trains` and `get_fare`, both run by the app's own code. A user asks for the price of tomorrow's first train to Lyon, and the app's log shows three requests.

```text
request 1  tools array + user message
response   stop_reason "tool_use"; tool_use block: find_trains

request 2  original messages + assistant response + user message (tool_result)
response   stop_reason "tool_use"; tool_use block: get_fare

request 3  messages so far + assistant response + user message (tool_result)
response   stop_reason "end_turn"
```

**Request 1** carries the `tools` array and the question. The response contains a `tool_use` block, which holds a tool name and a JSON object of arguments. The app extracts the arguments and queries its timetable database.

**Request 2** reports the output in a `tool_result` block, placed in a user message that follows the original messages and the assistant's response. Claude asks for a second tool, so `stop_reason` is `"tool_use"` again and the app repeats its work, this time with an HTTP call to a fare service. A response may hold more than one `tool_use` block, and the app runs each of them.

**Request 3** returns `"end_turn"`, and the loop exits.

The extra requests exist because Claude can't run the app's code, so every client tool call is a round trip that the app drives. The app does so with a `while` loop that continues as long as `stop_reason == "tool_use"`. Any other value ends it. Had the last response said `"max_tokens"`, `"stop_sequence"` or `"refusal"`, the loop would have exited as well, and the app should handle that stop reason.